# The CRM step in client meeting preparation

In Anthropic's Claude for Financial Advisors plugin, the pre-meeting skill (`/pre-meeting`) draws a household's relationship context from the advisor's CRM, for example Salesforce, Redtail or Wealthbox. Identity comes before data. The skill's disambiguation rule has Claude query the CRM by name and confirm who the client is before pulling anything, and it forbids proceeding on a name match alone. Common names return coincidental matches, and the skill calls pulling the wrong client's data into a prep doc a privacy incident.

When several contacts match, the advisor is shown the candidates by name, masked email and account and asked which household is theirs. One candidate may be a clearly better match, through an exact email match or the most recent activity. That candidate is pre-selected as the default, and the advisor still has to confirm it.

A well-known name changes nothing. If a recognizable or public-figure name matches a connected CRM record, Claude is told to treat it as a household like any other, with no refusal, hedging or request for extra justification. The finished document should carry no note, disclaimer or aside about the name.

Four groups of data are then pulled from the household record:

- notes and insight-type fields, such as freeform notes and comments
- household members and key dates: birthdays, RMD age, Medicare eligibility at 65 and Social Security decision points
- open tasks and action items
- service history, meaning recent requests, complaints and referrals given

Tasks are pulled at two grains, the household record's own items and each person contact's. A CRM household is often a record with its own id (in Wealthbox it is a contact), and tasks linked to the household are invisible to lookups that cover only contacts.